**`_resolve`: path traversal guard for `memory_20250818`**

`_resolve` is the method in the Claude Cookbook's Python handler for the Claude API's `memory_20250818` tool that guards against path traversal, where a path such as `../../etc/passwd` reaches outside the memory directory. It strips the `/memories` prefix, resolves the remainder against the base directory `self.base`, and raises an error if the result lies elsewhere:

```python
def _resolve(self, path: str) -> Path:
    rel = path.removeprefix("/memories").removeprefix("/") or "."
    resolved = (self.base / rel).resolve()
    if not str(resolved).startswith(str(self.base.resolve())):
        raise ValueError(f"path escapes memory directory: {path}")
    return resolved
```

Any backend for this tool should include such a guard.